**Exporting Claude's memory files from Anthropic**

*We want nightly backups of whatever Claude saves with the memory tool. Which Anthropic endpoint do I call to download those files?*

Anthropic has nothing for you to download, because it hosts no storage for the memory tool. The tool is client-side. Claude's part ends at requesting a file operation, such as viewing or creating a file, in a `tool_use` block. Your application receives that request, performs it on your own infrastructure, and returns the outcome in a `tool_result` block.

Every memory file therefore lives wherever your handler code wrote it. That could be files on disk, a database, or cloud storage, and the choice of location and storage method is yours. Point your backup job at that store.